**One of our Claude Managed Agents agents already has a custom tool with an `ant__` prefix. I figured it was grandfathered in, so why can't I update an unrelated setting on the agent?**

The tool can exist, but it restricts updates. In Managed Agents (beta), new custom tool names can't start with `ant__`. For an agent that already carries such a tool, an update is accepted only when it sends `tools` (`Tools` in C# and Go) and that list no longer contains the `ant__` name. An update that leaves `tools` out doesn't meet the condition. In your next update, include the `tools` list alongside your other change, with the offending tool either renamed or removed.